Adaptive thinking is a Claude thinking mode in which the model itself decides how much to think, with the effort parameter steering that decision. Claude Opus 5.5 is one model that uses it. The term is distinct from extended thinking, which refers to the manual mode on earlier Claude models that is configured through `budget_tokens`.